The monthly recap is a Claude feature for Free, Pro, Max, and Ultra plans that summarizes the topics you brought to Claude and when you used it. It isn't offered on Team or Enterprise plans. Recaps that Claude has saved for you are part of your Claude data export. There are exceptions: recaps you deleted are left out, and so are certain recaps that the app hides, such as one replaced by a newer recap for the same months or, normally, one that drew on a chat you later deleted.